**Kobiton test run in progress. Can Claude watch it and tell me what's happening?**

Yes, through `monitor-test-run`, one of the skills in the Testing plugin that the Claude marketplace offers for the Kobiton mobile testing platform. Its job is to watch a test run that is already going and narrate it to the user.

The skill lays out a sequence. First it reads the organization's live-remediation flag, and it does this up front. Then it polls the run, checking again and again until every execution in the run is terminal, meaning it has reached a final state. It also surfaces the live-remediation URL to the user. Monitoring continues until all executions are terminal, not only the first one to finish.